**Q: Charts in the S&P Global `earnings-preview-single` skill: custom code or supplied functions?**

Supplied functions only. The skill, part of the S&P Global plugin in Anthropic's financial-services repository, takes its HTML template, CSS and Chart.js configuration from `report-template.md` and forbids custom inline Chart.js code. Claude must use these pre-built helpers from the template:

- Figure 1: `createRevEpsChart(canvasId, labels, revenueData, epsData, revLabel)`
- Figure 2: `createMarginChart(canvasId, labels, grossMargins, opMargins)`
- Figure 3: `createRevGrowthChart(canvasId, labels, growthData)`
- Figure 5: `createAnnotatedPriceChart(canvasId, labels, prices, earningsDates, ticker)`
- Figure 6: `createCompPerfChart(canvasId, labels, datasets)`
- Figure 7: `createPEChart(canvasId, companies)`

The skill describes these functions as "pre-built, debugged" and requires these exact ones.